# Migration notes: from a claude.ai prototype to the Messages API

A consultant has been producing client reports by hand in claude.ai and now wants a service to do it through the Claude API's Messages API. The prototype relies on two kinds of Agent Skills, which are packaged instructions and resources that Claude uses when relevant. Pre-built Skills come from Anthropic and cover PowerPoint, Excel, Word and PDF. Custom Skills are the ones you write.

## What the prototype had

- **Pre-built Skills.** The consultant configured nothing. On claude.ai these Skills are active whenever you create documents.
- **A custom house-style Skill.** It was added as a zip file upload. That option requires a Pro, Max, Ultra, Team or Enterprise plan, and code execution must be enabled.

## What the API request needs

1. **Include the code execution tool.** Skills run inside this tool's container, so it is a prerequisite for any Skill on the API.
2. **Name each Skill in `container.skills`.** Every entry carries a `type` and a `skill_id`, and the pattern is identical for pre-built and custom Skills.
3. **Reference document Skills by ID.** No upload is needed for these four:

| Format | `skill_id` |
| --- | --- |
| PowerPoint | `pptx` |
| Excel | `xlsx` |
| Word | `docx` |
| PDF | `pdf` |

4. **Upload the house-style Skill.** Custom Skills for the API are created through the Skills API (`/v1/skills` endpoints).

For a Word report with a spreadsheet appendix, the request lists `docx`, `xlsx` and the custom Skill in `container.skills`, alongside the code execution tool.